Whether a RAG (Retrieval-Augmented Generation) application reaches Claude through Microsoft Foundry, Amazon Bedrock, Amazon Bedrock (bedrock-runtime), Claude Platform on AWS, the Claude API, or Claude Models on Google Cloud in its Anthropic managed or Google managed form, it can send its own text for Claude to cite. No listed platform narrows the choice of model for this. The interface common to all seven is the Messages API, and the content type is the `search_result` block.